**Design note: routing between Claude and Apple's on-device model**

*Context.* A travel app written in Swift uses Apple's Foundation Models framework. We are adding Claude for Foundation Models (github.com/anthropics/ClaudeForFoundationModels), a beta Swift package that offers Claude to that framework as a server-side language model.

*Who routes.* Our code does. The app picks Claude or Apple's on-device model by supplying the one it wants to each `LanguageModelSession`, so routing is settled at the point where a session is created.

*Data path.* Sessions backed by Claude talk directly to the Claude API. Apple is outside that path and has no view of our prompts or of Claude's responses.

*Claude path during development.* Everything starts from `ClaudeLanguageModel`, which is passed to the session:

```swift
import FoundationModels
import ClaudeForFoundationModels

let model = ClaudeLanguageModel(
  name: .sonnet5,
  auth: .apiKey(ProcessInfo.processInfo.environment["ANTHROPIC_API_KEY"] ?? "")
)

let session = LanguageModelSession(model: model)
let response = try await session.respond(to: "Plan a 4-day trip to Buenos Aires.")
print(response.content)
```

*Model selection.* The `name:` argument is a `ClaudeModel`. We use compiled-in constants, so moving to another model looks like `ClaudeLanguageModel(name: .opus5_5, auth: auth)`, where `auth` is the same credential setting. If we need an ID that the package hasn't compiled in, we construct a `ClaudeModel` and give it explicit capabilities.